The Claude Code Level 1 workshop from Anthropic, titled "From Ticket to Pull Request", teaches a set of working habits one topic at a time. Anthropic says these habits make Claude Code work on any codebase. There are five: set the context first with a CLAUDE.md (which attendees fill with their team's standards), manage your context, plan before you build, turn what you repeat into a skill, and let subagents and hooks check the work.